The `?officecdn=` parameter, added when an administrator downloads the manifest (the XML file that points Office to the add-in) for Claude for Microsoft 365 in Claude for Government, chooses the Microsoft host from which the Claude pane loads Microsoft's `office.js` library at startup. The add-in is in early access. Devices must be able to reach the chosen host:

- no parameter: `appsforoffice.microsoft.com`
- `?officecdn=gcc`: `appsforoffice.gcc.cdn.office.net`
- `?officecdn=gcch`: `appsforoffice.gcch.cdn.office.net`
- `?officecdn=dod`: `appsforoffice.dod.cdn.office.net`